An invalid refresh token stops Claude Managed Agents (beta) from renewing a user's OAuth access token, and so does an irrecoverable error from the OAuth server. Either one leaves an `mcp_oauth` credential, the OAuth credential type that vaults keep for MCP servers, unable to refresh. Applications that subscribe to vault and credential webhooks hear about it through a single event name covering both causes: `vault_credential.refresh_failed`.